Before an edit is saved to a privacy practice profile in Anthropic's claude-for-legal privacy plugin, the user is meant to see the existing value, supply a new one, hear what will change downstream and confirm. Writing to the config comes last among these five steps. Changes are to be handled singly, without Claude putting the full cold-start interview questions to the user again. These instructions to Claude come from the `/privacy-legal:customize` skill.